Ask the network team for its copy of the forward proxy's root certificate authority (CA) certificate if you plan to build Claude Enterprise MCP tunnel images for a proxy that intercepts TLS. That certificate is one of five requirements. The other four are a container registry, a decision on the certificate option, Docker, and cosign at version 3 or later. Together these are the prerequisites for building images for TLS interception.